**Default values of the three application settings in Claude for Government**

**Claude Desktop**, **Claude Code**, and **Claude for Microsoft 365** are settings in the **Product availability** category of the Claude for Government **Config** page. The **Claude Desktop** setting makes Claude Desktop available and is on by default. **Claude Code** makes the Claude Code command-line tool available and starts off. **Claude for Microsoft 365** makes the add-in for Excel, Word, and PowerPoint available, and its default is also off.